The JWT app type on the Zoom Marketplace is deprecated, according to the Zoom plugin's `build-zoom-rest-api-app` skill in `anthropics/knowledge-work-plugins`. JWT stands for JSON Web Token. The skill tells developers to use Server-to-Server OAuth instead, the flow that it associates with backend automation. It also marks the boundary of the deprecation: what is deprecated is the JWT *app type* on Marketplace, not JWT token signatures.